"iOS Common Issues" is a troubleshooting guide for apps built with the Zoom Meeting SDK on iOS. It ships with the Zoom plugin, a Claude plugin for planning, building and debugging Zoom integrations, kept under partner-built in Anthropic's knowledge-work-plugins GitHub repository. The guide covers four problem areas: join or start failing with a generic error, delegate callbacks that are missing or late, audio route or interruption issues, and regressions after an upgrade.